Varonis, Tenable, and Vero Security each integrate with the Claude Compliance API, which is available to Claude Enterprise plans and Claude Platform customers. Varonis lets security and governance teams monitor Claude usage, investigate misuse across full sessions, and assess AI-related risk with data context. Tenable relies on visibility into how users interact with Claude Enterprise to detect malicious and suspicious activity. Vero Security provides security insights for enterprises, with context for governance and policy enforcement.